**How the law-student plugin learns a student's year, classes and bar plans**

Before it can plan study time, Anthropic's claude-for-legal law-student plugin needs to place the student in their program. It asks whether they are a 1L, 2L, 3L or LLM, which of T1 to T4 describes their school, and which classes they are taking this semester, along with each one's exam format and their position in the syllabus. Bar jurisdiction and target date are requested too, where the student knows them. These questions take roughly a minute and form "Where you are", Part 1 of the `/law-student:cold-start-interview` skill.